**Earlier breakpoints survive when a turn-scoped message clears**

A turn-scoped system message (`clear_at: "next_user_message"`; Claude Messages API beta, header `mid-conversation-system-clear-at-2026-08-21`) stops rendering on the request that appends the next user message. The prompt cache built before it stays usable on that request. A `cache_control` breakpoint on the turn that the message followed still matches, and so does any breakpoint placed earlier in the prompt. When the breakpoint is on the turn directly ahead of the cleared message, the only history reprocessed is the single assistant turn lying between that message and the new user message.